**Everyone says all tool results belong in a single user message. With Claude's async tools, am I breaking that rule by sending more output for the same call afterward?**

You aren't. Async tools are an optional feature for slow custom tools, and the single-message rule has a narrower scope for them: it applies to the first `tool_result` block of each call.

Suppose Claude returns two `tool_use` blocks in one assistant turn, a quick lookup and a long report job. The user message that follows contains the first `tool_result` for each of the two calls, together. While the report job is still running, its later `tool_result` blocks go in later messages.

The pattern to avoid is scattering those first results over separate user messages, because that history teaches Claude to avoid parallel calls.